A Model Context Protocol (MCP) server that still depends on session-scoped state has one holding position: remain on the older protocol version, then adopt the new one after moving to explicit handles such as a `basket_id` passed in tool arguments. No deprecation period was planned, because sessions were set to disappear outright in the next spec version. This clean break was the rollout chosen by SEP-2567, created on 2026-03-11.